**The check-and-reply cycle of a programmatic tool calling client**

The client side of programmatic tool calling on the Claude API (code execution tool `code_execution_20260120` or later) is a repeating cycle. A continuation is the request that returns tool results to Claude's paused code, and every response to one gets the same treatment:

1. Read `stop_reason`.
2. Read the `caller` of each `tool_use` block.
3. If `stop_reason` is `"tool_use"` and a `caller` names a code execution version, the code has paused again.
4. Send one user message holding a `tool_result` for every pending programmatic call, then return to the first step.